When Claude Enterprise controls differ from department to department and risk isn't a dividing line, one group for each department or team is enough. The identity provider usually holds that arrangement already. The limit appears with a risk boundary that spans departments: nothing exists for it to attach to until the organization adds a group. This choice of group pattern is called mirroring your company's org chart.